`Managed settings contain invalid entries, including PreToolUse/PermissionRequest hooks that are NOT loaded; fix or remove each entry:` heads a block that Claude Code writes to stderr during a non-interactive `-p` run. It means one of the organization's managed settings sources contains a hook entry that Claude Code can't load, and that hook doesn't run. If a line in the block lists that source's `hooks` field as ignored, none of the hooks from that source run.